**Look-Alike Options in the `ant` CLI, Compared**

Some options in `ant`, the Claude API's CLI, resemble each other closely enough to be swapped by mistake.

**`--raw-output` and `--format raw`.** The first, also written `-r`, removes the quotes around string results, like `jq -r`. The second is a value of `--format` that prints the response body's raw JSON bytes without auto-paginating.

**`json` and `pretty`.** Both are `--format` values, alongside `auto`, `jsonl`, `yaml`, `raw` and `explore`. Indented JSON comes from `json` or `auto`. The `pretty` value boxes the response for a person to read and doesn't produce JSON. A format is chosen like this:

```bash
ant models retrieve --model-id claude-opus-5-6 --format yaml
```

**`--format` and `--format-error`.** These work the same way, but `--format-error` applies to error responses. `--transform`, which reshapes a response with a GJSON path, has the matching partner `--transform-error`.

**`--api-key-stdin` and `--auth-token-stdin`.** Both take a credential from standard input: an API key for the first, a bearer token for the second. Each consumes all of standard input, which leaves no room for a piped request body. Pass the body with flags when using either one.

**`--workspace-id` and `--workspace-id`.** One name has two meanings. As a global flag, it sends a workspace ID (`wrkspc_...`) in the `anthropic-workspace-id` header for API keys scoped to the organization, equivalent to setting `ANTHROPIC_WORKSPACE_ID`. On Admin API commands it is the command's own flag, naming the workspace being managed.